**When `/stickers`, `/radio` or example prompts stop appearing in Claude Code**

If `/stickers` or `/radio` does not work, or example prompts, the tab title's mark, or the shipped spinner tips and words are missing, a built-in plugin may be off. Claude Code 2.1.333 made every one of these features require its built-in plugin to be running. Two things were left outside that requirement and continue to display regardless: tips supplied through `spinnerTipsOverride`, and `spinnerVerbs`.